Deals at a cybersecurity training vendor keep arriving half decided. Prospects have already formed opinions before the first call, and the contact who likes the product often struggles to persuade colleagues. Dele, the product marketing lead, wants to understand both ends of this.

The `buyer-enablement-tools` skill in the Kowalah plugin, listed in the Claude marketplace for marketing team leaders, is framed around his two questions. Its description asks: "What do buyers find and use before they talk to us, and what can we give them to make the case internally?" The skill runs a buyer experience audit, meaning a review of what a buyer meets while researching. According to the description, the audit looks at what AI assistants, search, review sites and communities say, which are places Dele's prospects may consult before contacting his company.